The team behind a hotel chain's internal booking assistant plans its maintenance calendar once a year. They need to know how often the credential that keeps their private MCP server reachable from Claude has to be swapped, and who does it.

For an MCP tunnel in Claude Enterprise, that credential is the connect token. A tunnel client uses it to connect to the tunnel and to receive the tunnel's requests. Three lifetimes are on offer: 90, 180, or 365 days, chosen by an Owner (Owner or Primary Owner) in claude.ai.

Renewal takes two parties. An Owner creates a new connect token, and the team running the tunnel stack replaces the old token with it. A yearly planner can ask for 365 days and schedule both steps ahead of the expiry date, since requests fail once the connect token expires.